Checking packages for known vulnerabilities, adding runtime protection and producing a single link for connecting a Patchstack account are the steps involved in setting up Patchstack in a JS/Node project. In the Patchstack plugin for Claude, one skill carries out all three on the current project. That skill is named "setup".